Marisol runs bookings for a small wedding venue and keeps the schedule, vendors and deposits in Teable. She already drafts emails with Claude and wants to check and fix those tables without switching windows all afternoon.

The Teable plugin in the Claude marketplace, made by Teable, covers that. It lets a user work with Teable projects from Claude. Once she adds it, she can browse her tables and their fields, and she can query, create, update and delete records, for example correcting a deposit amount or removing a cancelled booking. For questions that span several tables, the plugin can run read-only SQL, meaning queries that read data without changing it. It also reaches the rest of the Teable API, and it supports building Teable apps locally with the `teable` CLI, Teable's command-line tool.